Before anything else, an app built on the Zoom Apps SDK (`@zoom/appssdk`) has to initialize the SDK and declare its capabilities, such as `'getMeetingContext'` and `'shareApp'`. One call does both jobs, and it answers with an object of the form `{ runningContext, clientVersion, unsupportedApis }`. That required first call is `zoomSdk.config()`, shown here with version `'0.16'` and an ellipsis in place of any other capabilities:

```javascript
await zoomSdk.config({
  capabilities: ['getMeetingContext', 'shareApp', ...],
  version: '0.16'
});
```